**Q: I found a few Python files with similar names in the `scripts/` folder of claude-agent-sdk-python. Could someone explain which one does what when the SDK is released?**

All release-related scripts for the Claude Agent SDK for Python live in `scripts/`, and there are four. Two of them edit version numbers: `update_version.py` updates the SDK version in `pyproject.toml` and `_version.py`, while `update_cli_version.py` updates the bundled CLI version in `_cli_version.py`. The other two deal with the Claude Code CLI binary. `download_cli.py` downloads that binary for the current platform. `build_wheel.py` downloads the binary, builds the wheel and then retags it with platform-specific tags.